The Claude add-in for Microsoft 365 had a known issue on Windows following the September and October 2026 Microsoft 365 updates. After those updates, some users were missing their chat history and their uploaded skills in the add-in. Anthropic reported that it was working with Microsoft to solve the issue.